When a subagent's own thread is what needs debugging in a multiagent Claude Managed Agents session, a terminal attachment falls short: it tracks just the primary thread, coordinator-subagent messages included. Every thread is followed by the browser-based viewer, which Anthropic's `ant` CLI launches with an extra flag:

```sh
ant beta:sessions connect sesn_011CZkZAtmR3yMPDzynEDxu7 --web
```

The flag that switches from single-thread terminal coverage to all threads is `--web`.